**Microsoft Purview labels on Claude Compliance API upload events**

*Q: We tag documents with Microsoft Purview. Can I see those tags on files uploaded to Claude? Some of my events have nothing there, so I assume the feature was off.*

The `claude_file_uploaded` activity in the Claude Compliance API feed (`GET /v1/compliance/activities`) has a `purview_sensitivity_labels` field. It reports the Microsoft Purview sensitivity labels that the file had at the time it was uploaded, as one of four variants: Found, NotApplicable, Unreadable or NotChecked.

Your assumption goes too far, though. The field is null or absent whenever no answer was recorded. One possible cause is that Anthropic had not enabled the field for your organization when the file was uploaded, but an absent value does not show that the field was off.